Text with separators can pass for a table on a slide, so the Pitch Agent's pitch-deck skill makes verification mandatory after every table is created. With the python-pptx library, the test walks through `slide.shapes` and reports the dimensions of real table objects:

```python
for shape in slide.shapes:
    if shape.has_table:
        print(f"✓ Found table: {len(shape.table.rows)} rows, {len(shape.table.columns)} columns")
```

The counts come from `len(shape.table.rows)` and `len(shape.table.columns)`. This programmatic check, built on `has_table`, is given in the PowerPoint XML Reference in anthropics/financial-services.